Before his design studio adds anything to Claude, Tomasz, who handles its IT, writes a short internal note recording which operations the addition exposes. A designer has asked for tldraw, a plugin for drawing and diagramming with Claude, so he needs the exact names. He finds them under "Tools" on the tldraw listing in the Claude marketplace, at claude.com/marketplace/plugins/tldraw. The listing names six tools:

```
diagram_drawing_read_me
create_shapes
update_shapes
delete_shapes
read_checkpoint
save_checkpoint
```

Three of the names refer to shapes: create_shapes, update_shapes and delete_shapes. Two refer to checkpoints, read_checkpoint and save_checkpoint, and the remaining one is diagram_drawing_read_me. Tomasz copies all six into his note exactly as the tldraw listing spells them.